**I never remember preset names. If I tell Claude I want "clean" or "viral" captions, how does the quickdesign skill turn that into a setting?**

The quickdesign skill in anthropics/claude-plugins-community maps everyday wording to the `--style` presets of `quickdesign video subtitle`:

- "TikTok-style", "creator selfie" or "single word pop" selects `tiktok`.
- "Clean", "professional", "minimal" or "editorial" selects `minimal`.
- "Music video", "lyric video" or "karaoke" selects `karaoke`.
- "Punchy", "attention grab", "hook style" or "viral" selects `reels-pop`.

So "clean" leads to `--style minimal`, and "viral" leads to `--style reels-pop`. When you say nothing specific about style, the skill tells Claude to omit `--style`, which applies the `default` preset.